# Questions a security reviewer asks about pivot.claude.ai redirects in Claude's Office add-ins

**The browser lands on an Anthropic domain during sign-in. Do our tokens pass through Anthropic?**
No. In the Claude for Microsoft 365 add-ins, the identity provider redirects to `pivot.claude.ai` during Microsoft admin consent, MCP (Model Context Protocol) connector authorization and Google sign-in for Vertex AI. Access tokens for your mailbox, connector or cloud provider do not travel through Anthropic's servers in any of these flows.

**Does Claude account sign-in redirect there as well?**
It does not. That flow involves no redirect.

**The Google and MCP redirects contain an authorization code. Could it be redeemed by itself?**
An authorization code alone cannot be traded for an access token. The token endpoint requires a second secret that the add-in on the user's machine holds, and the secret differs by flow.

**What is the secret for an MCP connector?**
It is a Proof Key for Code Exchange (PKCE) verifier, a random value that the add-in generates locally. Only its SHA-256 hash goes to the identity provider at the start of sign-in, while the verifier stays in browser session storage. Any exchange that fails to present the original verifier is refused by the token endpoint.

**What is the secret for Vertex AI?**
It is the `client_secret` of the Google OAuth client that your organization created during setup. Each user's machine receives it as part of the add-in's configuration. Its only destination is `oauth2.googleapis.com`, during token exchange, and Anthropic does not possess the value.